Agemo began as an applied AI lab. Its early focus was an AI system that could generate back-end systems for workflow automation. To develop AI reasoning capabilities, the company worked with François Chollet, inventor of Keras, and Mike Knoop, co-founder of Zapier. Agemo later shifted its focus to CodeWords, its platform that lets non-technical users build automations through AI chat.